# Canvas or Raw Data Pipe: Two Ways to Get a Participant's Video in the Zoom Video SDK

The Windows guide in the Zoom plugin's Video SDK skill (partner-built, in `anthropics/knowledge-work-plugins`) shows two routes to video, and both begin at a user object.

User objects come from the session. `getSessionInfo()` returns `IZoomVideoSDKSession`, whose `getMyself()` gives the local `IZoomVideoSDKUser*` and whose `getRemoteUsers()` gives a vector of the other participants. The session also offers `getSessionName()`, `getSessionID()` and `getSessionHost()`. Remote users carry the same methods as the local one, so both routes below apply to either kind.

| | Canvas | Raw data pipe |
|---|---|---|
| Getter on `IZoomVideoSDKUser` | `GetVideoCanvas()` | `GetVideoPipe()` |
| Type returned | `IZoomVideoSDKCanvas*` | `IZoomVideoSDKRawDataPipe*` |
| Purpose | SDK rendering | Raw data |
| Subscribe | `subscribeWithView(hwnd, aspect, resolution)` | `subscribe(resolution, delegate)` |
| Unsubscribe | `unSubscribeWithView(hwnd)` | `unSubscribe(delegate)` |
| Other methods | `setAspectMode(aspect)`, `setResolution(resolution)` | `getVideoStatus()` |

A canvas is given a window handle, `hwnd`, and the SDK renders into that window. A pipe is given a delegate, which is your own implementation of `IZoomVideoSDKRawDataPipeDelegate`. That delegate sits at Level 5, the deepest level of the hierarchy. It receives frames through `onRawDataFrameReceived(YUVRawDataI420*)` and status changes through `onRawDataStatusChanged(status)`.

The guide suggests the canvas for a standard video conferencing UI. It suggests the pipe for custom effects, AI processing and recording, where your code converts YUV to RGB and renders the result.